# Pre-launch checklist for an OAuth-protected MCP server

Work through these items before releasing a Model Context Protocol (MCP) server that accepts OAuth access tokens over HTTP.

- [ ] **Validation comes from a library.** Well-tested libraries handle signature checks, claims validation, and authorization decisions. No token validation is written by hand.
- [ ] **A single issuer is trusted.** Tokens from any other issuer or tenant are rejected. Skip this restriction only if the server is meant to be multi-tenant.
- [ ] **Downstream APIs each have their own token.** If the server calls other APIs, it gets a separate token for every one of them. The related issue is called Token Passthrough.
- [ ] **Consent is per client when proxying.** A server that proxies OAuth with one static client ID asks the user for consent for each MCP client. The related attack is the Confused Deputy Problem.
- [ ] **Outages yield `5xx`.** If the JWKS endpoint or the introspection endpoint is unreachable, the response is a `5xx` status. A `401` would force users to log in again while leaving the problem unsolved.

The last item needs extra care if your code began as one of the example servers in MCP's authorization guide. The TypeScript and Python versions already return `5xx` in an outage. The C# version behaves that way only until its first download of the keys, so confirm what your server returns after that point.